Nobody inside an organization can flip a claude.ai switch that opens a tunnel to its private Model Context Protocol (MCP) servers, even when the organization pays for Claude Enterprise. The only route is a request to the Anthropic account team that includes the organization ID from **Organization settings > Organization and access**. Anthropic enables the feature for each organization separately. Until that happens, MCP tunnels in claude.ai can't be used.